The Paxton Legal Research connector for Claude is read-only. What it searches is legal sources, such as U.S. statutes, regulations, rules and case law, and it does not search the user's private matter files. It also cannot edit documents or upload them. Paxton states these limits in the connector's Claude marketplace listing.